**We'd rather stay within AWS. Is an organization on the Claude API the only home for user profiles that we use with Amazon Bedrock, and which access type do they need?**

There is a second option. Amazon Bedrock users normally create user profiles, which let requests be attributed to end customers, in an organization on the Claude API, but you can create them on Claude Platform on AWS instead. If you also serve those end customers on the Claude API, though, create every profile in the organization that serves them there.

As for access type, Amazon Bedrock works with both values, `application` and `passthrough`. Claude Models on Google Cloud (Google managed) accepts either one too.